**To remove the RBAC Group default Claude Code managed settings, I send a DELETE, correct?**

No, clearing is done with POST. In Anthropic's beta organization API, the Update RBAC Group Default Claude Code Managed Settings endpoint handles it:

```
POST /v1/organizations/claude_code/managed_settings/rbac_group_default
```

That one endpoint covers three actions. It sets the default Claude Code managed settings, replaces them, or clears them when you pass `null`. The default in question is what members receive in `rbac_groups` mode when they belong to no RBAC Group in `rbac_group_order`. To check the current default before or after an update, send a GET request to the same path.